Hand-crafting a system prompt with task-specific instructions does not scale across many tasks, Anthropic argued in its April 2026 article on agent harness design. Each extra token draws down Claude's attention budget, and filling context up front with rarely used instructions is wasteful. In the alternative it described, only a short description, written as YAML frontmatter, sits in the context window from the start. If a task calls for more, Claude uses a read file tool to progressively disclose the full content. These packages of instructions are called skills.